The logs of a museum's audio-guide writing tool show one failed background job that no staff member requested. The developer shrugs, since nothing completed, until a colleague points out that the older server release may no longer be an easy fallback.

The colleague is right. On a self-hosted Claude Managed Agents server, dynamic workflows (in beta) are on by default. An agent whose multiagent type is `multiagent_20261001` has them unless its definition turns them off, and it can start a workflow run, the background execution of a script it wrote to launch many agents, without being asked.

After the first run, even a failed one, releases that predate dynamic workflows can't start on the database. Rolling back to one means restoring a backup from before that run and losing later changes.